**Dropping the tool list is the wrong off switch**

To stop Claude from calling tools for one request, it's tempting to send an empty or shortened tool list. On a model with preserved thinking, such as `claude-haiku-5-5`, that makes every piece of thinking in the conversation invalid, since the tool definitions precede all of it. The same happens when a non-deferred tool is added or even lightly reworded; only deferred tools escape this. Keep `tools` identical, and set the Claude API's `tool_choice` parameter for that single request instead:

```json
{
  "tool_choice": {"type": "none"}
}
```